Marketing at a tea company has fallen for a new product name and asks the paralegal whether it is safe to print on packaging. The paralegal can get a first look from the clearance skill of the `ip-legal` plugin in Anthropic's claude-for-legal repository, by putting the proposed mark in quotes:

```
/ip-legal:clearance "APEXLEAF"
```

The skill runs a knockout search and a first-pass likelihood-of-confusion review of the mark. It returns three things: a knockout-hit list, a likelihood-of-confusion factor analysis, and flags for attorney review.

What the paralegal cannot do is tell marketing yes or no on that basis. The output is not a go/no-go decision. It is a research package for an attorney, not a clearance opinion, and the attorney still signs off.